**Questions and Answers: GitLab's Use of Claude**

*What is GitLab, and where does Claude fit?*
GitLab is a software development, deployment and security platform that helps companies manage the entire software development lifecycle. Anthropic's customer story describes it as the most comprehensive DevSecOps platform. Claude drives AI-powered features across it.

*What results does Anthropic's customer story report?*
It reports that several Claude-powered features were implemented across the platform, that users received high-context and accurate code generation from Claude, and that GitLab's engineering team developed and deployed AI features faster.

*Did GitLab's engineers need machine learning experience to build those features?*
Principal Engineer Jessie Young said Anthropic's tooling is approachable for somebody without a machine learning background. In Young's words, "Anthropic's developer tools and docs enable us to have dozens of people with more traditional software engineering backgrounds work on AI features."

*How does GitLab respond when new models appear?*
The company takes a multi-model approach and set up a model evaluation team for this purpose. The team looks at two kinds of candidates, new vendors and new versions of models, so that each task is handled by the best tool.